A deck review that only reports findings and never changes a slide can follow the same steps wherever it runs, and only the input differs. That input is an uploaded `.pptx` file in chat, or the presentation currently open in the PowerPoint add-in. Working out which of the two applies is what Claude is asked to do first. This no-edit design belongs to ib-check-deck, the presentation quality checker that Anthropic includes in the Pitch Agent plugin of anthropics/financial-services.